A chat feature built on Claude is tested with conversations that span several turns, which raises the question of what receives the grade. It could be only the closing reply, every assistant turn taken separately, or the full trajectory. If nobody has expressly asked for turn-by-turn scores, the recommended approach is to judge how the conversation turned out. That default is grading the conversation outcome, and per-turn grading is used on explicit request.